`claude auth login` is the shell command for signing in to Claude Code, and it reads the pasted login code from standard input:

```bash
claude auth login
```

That makes it the fallback when pasting the code into the interactive login prompt does nothing. Another option is the terminal's alternate paste shortcut, often right-click or Shift+Insert in Windows Terminal. The fallback is not limited to WSL2, SSH, and containers. It also applies on native Windows and in any terminal where pasting into the interactive prompt fails.